A university's provisioning script connects a Claude setup to each course's Slack channel at the start of term and disconnects it at the end. The network is flaky, so the script retries. The developer added a lookup before every connect to avoid duplicates, and is puzzled by occasional `404` responses during cleanup.

With the Claude Tag API (beta, Claude Enterprise organizations only), the duplicate check is unnecessary. A Bundle is attached to a Slack channel or workspace at most once. Repeating the attach returns `200` with the existing Bundle target, the record of that attachment.

Detaching behaves differently: a repeated detach returns `404`. If the first detach succeeded but its response was lost, the retry gets that status. The cleanup code should expect `404` on a repeat and allow for the Bundle already being detached.